`actor.user_id`, `actor.email_address`, `actor.ip_address`, `actor.user_agent` and `created_at` are the Compliance API `Activity` fields suited to joins in a security information and event management (SIEM) system such as Splunk, Datadog, Microsoft Sentinel or Cribl. The user ID maps to your identity provider's stable user identifier, and the email address maps to directory email when no stable ID is available. The IP address lines up with network, VPN and endpoint logs. The user agent matches endpoint and device inventory and the client app. `created_at` supports time-window correlation with any source. Check `actor.type` first, because some actor types lack these fields.